An architecture practice invites outside consultants into a project channel as Slack guests. The channel was set up so that Claude is restricted while a guest is present. Amara, who handles the practice's IT, is about to move the channel into Terraform and has not written anything about guests.

The setting involved is `guest_policy`, which determines what Claude does in a channel while a Slack guest is in it. In the Anthropic Terraform provider (public beta), the `anthropic_beta_claude_tag_slack_channel` resource clears a stored `guest_policy` when `settings` leaves it out, including on the first apply, and that first plan does not list the change. Clearing a `guest_policy` of `restrict` can let Claude answer in the channel while a guest is in it.

To keep the Claude Tag channel behaving as it does, Amara imports it, runs a plan to see the stored policy, and adds that value to `settings`.